Organization discovery in the Claude Console, which lets people with a business email address find and join their company's organization during sign-up, has a limited scope. It applies to organization accounts on the Console and does not apply to individual accounts. An Admin must also enable it before anyone can use it. Organizations with single sign-on (SSO) enabled cannot use the feature.